**Metric units were required, and then the rule lapsed**

Partway through a cooking chat, an application inserts a system message telling Claude to give quantities in metric units. Later the application requests a summary and swaps the old messages for the `compaction` block it receives. The metric instruction no longer applies after that swap. With on-demand compaction (in beta on select models, header `compact-2026-09-04`), the summarized range takes in everything inside it, and text instructions there cease once the block is in place. This covers any mid-conversation `role: "system"` message within the range.